Long-running coding agents benefit from saved points that they can recover from, and Git can supply that checkpoint-and-recovery mechanism. A commit such as `git status && git add . && git commit -m "message"` is an ordinary shell command, as are a test run with `pytest && coverage report` and a build with `npm install && npm run build`. Claude reaches all three through the bash tool in the Claude API, a client tool whose commands the developer's application runs and whose output it returns in a `tool_result` block.